**Q: Am I right that the corporate-legal board-minutes skill letters exhibits in the order they come up, so the first one mentioned is Exhibit A?**

That's correct. The drafting notes of the board-minutes skill, in Anthropic's claude-for-legal GitHub repository, tell Claude to number exhibits in the order they appear: Exhibit A, B, C. The skill lists six common exhibits:

- management presentation
- financial statements
- valuation reports
- legal opinions
- waivers of notice
- consents

If a waiver of notice is attached in the opening and a management presentation appears under a later agenda item, the waiver would be Exhibit A and the presentation Exhibit B.